Google Cloud (Anthropic managed) exposes the Managed Agents beta's Create Deployment endpoint under `claude.googleapis.com`, with the project and workspace ID in the path. The bearer token comes from `gcloud auth application-default print-access-token`. In the call below, `deployment.json` stands for a file containing the JSON body.

```bash
curl https://claude.googleapis.com/v1/projects/$ANTHROPIC_GOOGLE_CLOUD_PROJECT/locations/global/workspaces/$ANTHROPIC_GOOGLE_CLOUD_WORKSPACE_ID/invoke/v1/deployments \
    -H 'Content-Type: application/json' \
    -H 'anthropic-version: 2026-10-21' \
    -H 'anthropic-beta: managed-agents-2026-04-01' \
    -H "Authorization: Bearer $(gcloud auth application-default print-access-token)" \
    -d @deployment.json
```